**Finding and citing internal documents in five steps**

To research a question inside a company's Google Drive, Claude can be given a fixed order of work. It decides first whether the topic is a product, market or customer matter, then searches the matching folder with targeted keywords. Next it pulls the 3-5 most recent or relevant documents, checks them against the `/Strategy & Planning/` folder for context, and cites each source by file name and date. Anthropic wrote this sequence as the "Research Agent Workflow" of a sample Drive navigation Skill for an example company, inside the competitive-analysis agent shown in its "Skills explained" guide of March 5, 2026.